**Q: In the Zoom plugin's sample approval card for Team Chat, each of the three buttons has a different style, doesn't it?**

It does. In the approval-request example from the Zoom plugin's message card reference, Approve uses `Primary` (blue), Reject uses `Danger` (red) and View Details uses `Default` (gray). The card combines a `head` title, a `message`, a `fields` block, a `divider` and the `actions` row, in that order. Here it is with the fields shortened to one entry:

```javascript
{
  "content": {
    "head": { "text": "Expense Approval Required" },
    "body": [
      { "type": "message", "text": "John Doe submitted an expense report" },
      { "type": "fields", "items": [{ "key": "Amount", "value": "$500.00" }] },
      { "type": "divider" },
      {
        "type": "actions",
        "items": [
          { "text": "Approve", "value": "approve_500", "style": "Primary" },
          { "text": "Reject", "value": "reject_500", "style": "Danger" },
          { "text": "View Details", "value": "details_500", "style": "Default" }
        ]
      }
    ]
  }
}
```